**Q: If I use the Optimization Function Selection skill from Anthropic's bio-research plugin, what will Claude ask me first?**

The skill instructs Claude to open Phase 1, project categorization, with three questions. The first asks for your primary goal, chosen from four options: A is understanding how biology works, B is enabling new experiments or capabilities, C is solving a practical problem, and D is something else. The second asks what success would look like in 3-5 years. The third asks who cares if the project succeeds. Claude and you then select the right optimization function together, meaning the metrics that suit the project, and position the work for maximum impact.